# Decision guide: native installer or `allow-scripts` for Claude Code on npm 12

Start by confirming the cause. After an npm install or update, `claude` may print `Error: claude native binary not installed.`, or on Windows the shell may be unable to run it. Run `npm --version`. When the version begins with `12`, npm skipped the postinstall step that puts Claude Code's binary in place, unless your npm config allows that step. A different major version points to another cause, such as disabled optional dependencies.

There are two ways to repair an npm 12 install. You can move to the native installer, or you can stay on npm and add Claude Code to `allow-scripts`, the list of packages whose install scripts npm may run.

| Your situation | Choose |
| :- | :- |
| You want updates that no longer depend on npm | Native installer |
| Claude Code is a local install in `~/.claude/local` | Native installer |
| Your `package.json` scripts call `npm install`, and you run them with pnpm 9, pnpm 10, Yarn 1 or another tool that passes them the setting | Native installer |
| Updating npm or reinstalling fails with `EACCES` | Native installer |
| You have a global npm install and none of the above applies | Either route |

The third row exists because those nested installs can fail with `EALLOWSCRIPTS` on npm 12.1 and later once the setting is saved.

In the `EACCES` case, `sudo` is the wrong answer, whether the failure came from updating npm or from `npm install -g @anthropic-ai/claude-code@latest`. Claude Code runs npm without `sudo` when it updates itself, so its automatic updates would hit the same error.

Switching takes two steps: install with the native installer, then uninstall the npm package. Updates stop using npm from then on, so the missing-binary error doesn't return.